Match recaps for an amateur football league are written by Claude. After a refusal, the generator retries on another model with the credit token, and when that retry is rejected it drops the token at once.

That skips a step. Fallback credit (beta, header `fallback-credit-2026-07-01`) bills a retry at cache read prices only when the retry sends the refusal's token, so recovery from a 400 error keeps the token for as long as possible. Three retries are tried in order:

1. Continue the partial response, with the token. This one is left out when `fallback_has_prefill_claim` is `false`.
2. Resend the original request, with the token.
3. Resend the original request with no token, at the normal price.

Step 3 must be skipped when server tools have run, because it would run them again. The refused response shows this through `server_tool_use` or `mcp_tool_use` blocks.